**Q: I've written MCP servers over stdio and HTTP. Which of those does the embedded UI use to talk to the host, and is it the same message set?**

Neither. MCP Apps, the interactive HTML interfaces that Model Context Protocol servers return for rendering in the chat, use postMessage as the transport between app and host in place of stdio or HTTP. The messages are built on JSON-RPC, as in the core protocol, but they form their own dialect of MCP. Some are shared with regular MCP, so `tools/call` will look familiar. Others exist specifically for apps, such as `ui/initialize`, and most of the new ones carry a `ui/` method name prefix.